The JSON-RPC `id` of a retried tool call MUST differ from the `id` of the original call in the ephemeral tool workflow of Model Context Protocol (MCP) proposal SEP-2322, Multi Round-Trip Requests (created 2026-02-03). If the first `tools/call` used `"id": 2` and received an `input_required` result, the retry uses another value, such as `"id": 3`. The rule supports decoupling: the two requests are completely independent, and the server processing the retry needs no information that is not directly present in it.